A construction firm's developer is building an audit screen and plans a timeline of every safety check run on each Claude plugin. She writes a loop over a list of results, but the record holds a single result, or nothing at all.

In the Plugins API, which only Claude Enterprise organizations can use, `content_scan` is not a history. It describes one scan of the served version, the version members get, through three fields:

```json
"content_scan": {"status": "completed", "assessment": "pass", "reason": null}
```

When a version has been scanned several times, the API reports the newest completed scan, if there is one. That stays true while a later scan is `processing` or after it has `errored`, so a `completed` result does not prove that no newer scan exists. A served version that was never scanned reads `"content_scan": null`, which her screen needs as its own case.